**Fable and Mythos with Anthropic SDK middleware: supported? Exact model IDs would help, including the preview one if it counts.**

Both families are supported, and the preview model counts. SDK middleware is the hook (also called an interceptor) that runs your code before the HTTP client sends a request and after the response arrives. Seven Fable and Mythos models work with it.

The three Fable IDs are `claude-fable-5-2`, `claude-fable-5-1` and `claude-fable-5`. The four Mythos IDs are `claude-mythos-5-2`, `claude-mythos-5-1`, `claude-mythos-5` and `claude-mythos-preview`. The numbered versions match across the two families, with `-5-2`, `-5-1` and `-5` in each, and `claude-mythos-preview` is the one extra entry on the Mythos side.